**I edited one redirect URI on our live Linked billing app, and the Claude Console listed a domain I never touched. Why? And can callbacks live on a second domain?**

That's expected for Linked billing (Claude Platform OAuth, beta). On a live app, only a change to the homepage or a redirect URI triggers a request for domain proof. Once triggered, the check runs over all of the app's domains, edited or not, and names any that your organization's proven domains don't cover. Local redirect URIs, such as those on `localhost`, are skipped.

After that kind of change, redirect URIs may be on domains besides the homepage's, provided your organization proves each one. Organizations with invoiced billing get no domain check on changes to a live app.